Before handing a monthly supplier check over to Claude, Mei, who manages a small bicycle shop, wants to know what the process involves from start to finish and at what point she gets to see results.

The `build-agent` skill in Anthropic's Small Business plugin, which turns a repeated manual task into a named, reusable skill, lays out seven steps:

1. Watch the task happen, or hear it described.
2. Separate what varies from what stays fixed.
3. Find the approval gates, the points where the skill stops for the owner's say-so.
4. Write the skill.
5. Test it on a real case, before the owner relies on it.
6. Register it and set the cadence.
7. Share it, with approval.

Mei sees real output at step five, where the new skill runs on a case she already knows the answer to. Scheduling and sharing come after that test.